**Q: First time building a Claude batch. Where exactly does the PDF live in a request? My guess was to paste the base64 string into the prompt text.**

The PDF gets a content block of its own, separate from the prompt. In Claude's Message Batches API, each request has a `params` object with a `messages` list. In the user message's `content`, put a block of type `document` first. Its `source` has type `base64`, media type `application/pdf`, and the encoded file under `data`. After it comes a `text` block with your question. In Python:

```python
import base64

with open("document.pdf", "rb") as f:
    pdf_data = base64.standard_b64encode(f.read()).decode("utf-8")

params = {
    "model": "claude-opus-5-6",
    "max_tokens": 1024,
    "messages": [
        {
            "role": "user",
            "content": [
                {
                    "type": "document",
                    "source": {
                        "type": "base64",
                        "media_type": "application/pdf",
                        "data": pdf_data,
                    },
                },
                {"type": "text", "text": "List the tables in this document."},
            ],
        }
    ],
}
```